**Structure of `enumeration.json` in asset-comps**

`enumeration.json`, the Phase 1 file of the asset-comps skill in Anthropic's anthropics/life-sciences repository, has four top-level parts: `subject_asset`, `competitors`, `threat_summary` and `anomaly_flags`. The `subject_asset` part describes the drug being analyzed: name, company, indication, target, mechanism, stage with region, key data, company-stated timeline (or "Not publicly available") and sources. Its indication is marked "(assumed)" only if the run chose it. The `threat_summary` part groups drug names by level:

```json
"threat_summary": {
  "level_1": ["drug1", "drug2"],
  "level_2": ["drug3"],
  "level_3": ["drug4"],
  "level_4": ["drug5"]
}
```